**Q: I'm new to this. My app has some agents and a pile of business rules, and I want to diagram it with the Playground plugin. Where do those parts go, and what color should they be?**

Both go in the Agent/Logic layer, and the color is a pale green. Anthropic's Playground plugin includes a code-map template for building interactive pages that show codebase architecture. Each component appears as a node, a rounded rectangle, and nodes are grouped into layers. In the template's light-theme palette, Agent/Logic covers business logic, agents and processors, and its node fill is #dcfce7, labeled green-100. Your agents and your business rules would therefore share one fill, along with any processors in the app.